**Q: I upgraded the C# SDK and can't find `external_id` or `trust_grants` on beta user profiles anymore. Where did they go?**

They were removed in version 13.18.0 of the Anthropic C# SDK (2026-12-07), together with the type for `trust_grants` and the field `external_user_onboarded_at`. Each has a replacement:

| Removed | Use instead |
|---|---|
| `trust_grants` | `programs` |
| `external_id` | `external_user_details.reference_id` |
| `external_user_onboarded_at` | `external_user_details.onboarded_at` |

Passing an older beta value such as `user-profiles-2026-08-18` or `user-profiles-2026-09-04` gets you that older format from the API, but the 13.18.0 types don't describe it. Moving your code to the replacement fields is the way to stay matched with the SDK's types.